Chrome DevTools is a plugin listed in the Claude marketplace under the identifier chrome-devtools-mcp. It lets a coding agent control and inspect a live Chrome browser directly. The listing also calls it Chrome DevTools MCP and summarizes it with two sample activities, recording performance traces and analyzing network requests. A developer uses it by asking Claude to interact with an application that is running in Chrome.